**Retention period start for projects (Claude Enterprise)**

A project's custom retention period on a Claude Enterprise plan starts from the time the project was last updated. Updates include creating a chat in the project and modifying the project knowledge base. The retention period is the length of time Claude stores the project after that last activity. When it ends, the project is permanently deleted together with its chats and artifacts.